**Response fields of List Message Batches**

The List Message Batches endpoint of the Claude API (`GET /v1/messages/batches`) returns an object with four fields. `data` is an array of `MessageBatch` objects. `first_id` is a string or null and holds the first ID in `data`. `last_id` is also a string or null and holds the last ID in `data`. `has_more` is a boolean that indicates whether more results exist in the requested page direction.